Lower user friction and a better approval chance both come from a short list of permissions, according to the Zoom plugin's authentication guide in Anthropic's knowledge-work-plugins repository. An app that only reads meeting data, for example, would request `meeting:read` and hold off on `meeting:write` until a feature creates or updates meetings. Requesting just what is needed and extending the list step by step as features grow is the guide's advice on Zoom OAuth scope selection.